A platform engineer at a travel company finds old keys that nobody claims, plus automated agents that hold permanent access. She needs to know what exists, who owns it, and how much damage each could do.

Two integrations with the Claude Compliance API split this work. Token Security discovers, governs, and secures the non-human identities (NHI) behind Claude usage, surfacing stale keys, ownership gaps, and agent activity in a unified NHI security platform. Venice discovers Claude Enterprise users and correlates AI agents with their owners' identities. It scores each one's blast radius, or potential reach, and flags standing privilege so teams can move it to just-in-time access, granted only when needed.

The unclaimed keys point to Token Security, and the always-on access points to Venice. For Claude Enterprise, both need the Primary Owner to enable the API in Organization settings > API, plus an access key.